**An update that still fails after an interrupt**

A developer interrupts a Claude Managed Agents (beta) session, sees it reach `idle`, submits new `mcp_servers`, and receives a 400 error anyway. One explanation is that interrupts do not end runs, and a paused run blocks the update just as an executing one does. Waiting for all runs to end resolves it, and so does asking the agent through a `user.message` to stop them. The blocker in this case is an open workflow run.